A freelance web developer wants Claude to keep working on a stubborn refactoring job through repeated attempts, without opening a second terminal or writing her own shell loop. The Ralph Loop plugin, found in Anthropic's anthropics/claude-plugins-official GitHub repository, has a command for this: `/ralph-loop`. It starts a Ralph Loop in the Claude Code session she already has open. A Ralph Loop repeatedly feeds an AI agent the same prompt so that it improves its work until the task is complete.

The command is defined in `plugins/ralph-loop/commands/ralph-loop.md`, whose frontmatter describes it this way:

```
description: "Start Ralph Loop in current session"
```

She runs the command once. The plugin's Stop hook, which intercepts Claude's attempts to exit, carries the repetition from then on, so no external bash loop is needed.